In non-interactive `claude -p` runs and the Agent SDK, this Claude Code error is the counterpart of the interactive `Did not re-enter` message:

```text
Error: cannot resume into worktree <path>: ...This session was not started.
```

Claude Code clears the worktree binding, the session's link to its isolated git checkout, before exiting, and the error says so. The next resume continues in the current directory without worktree isolation. Suppressed transcript writes prevent the clear from being saved. Before v2.1.260, Claude Code didn't write the cleared binding, so every retry of the same resume failed with the same error.